The `--profile` flag of the Anthropic CLI (`ant`) is strict from version 2.17.0. A request that uses it ignores `ANTHROPIC_API_KEY`, `ANTHROPIC_AUTH_TOKEN` and `ANTHROPIC_BASE_URL`. It also fails when the named profile is missing or not logged in, unless a credential arrives through `--api-key-stdin` or `--auth-token-stdin`. Two limits apply: naming the profile with `ANTHROPIC_PROFILE` leaves those three variables winning, and `ant beta:worker` ignores the flag.